Kenji runs international growth for a bicycle-parts retailer whose site exists only in English. The board has agreed to fund translations, and he has to propose which countries, which languages and which page versions deserve the money.

One skill in Automations.app's Search Console Skills plugin, available through the Claude marketplace, is built for this planning: `sc-localization-rollout`. The listing says that it prepares a country, language and page-locale opportunity matrix for multilingual SEO (search engine optimization) investment. The matrix rests on two inputs, Search Console and approved business context. For Kenji, this means that the business information used should be approved material, taken together with what Search Console shows. The result sets out opportunities by country, language and page locale, which are the three dimensions that his proposal to the board has to cover.